`ListObjectsV2` and AWS CloudTrail data events each provide alerts for new Safety Case and Safety Notice files in an Amazon S3 Case bucket for Enterprise Frontier Safeguards (beta), without changing the bucket. With `ListObjectsV2`, a recurring job lists `review-cases/` and `review-notices/`, compares the result with the previous run and alerts on each new object. With CloudTrail, turn on data events for both prefixes and match `PutObject` and `CompleteMultipartUpload` in an Amazon EventBridge rule. Anthropic doesn't recommend changing the bucket's own notification settings, because the setup file asks for no configuration edits after deployment except `ReviewExpiryDays`.